An engineer at a company that makes scheduling software hears from customers that their teams now work with Claude. His manager asks him what the company should build to reach those teams, and which technology to build it on.

For a listing in the Claude Marketplace, the thing to build is a connector or a plugin. Anthropic's announcement of September 23, 2026 directs companies building for teams that use Claude to create one using the Model Context Protocol (MCP) and Agent Skills. Anthropic describes both as open standards that it pioneered.

His connector or plugin would join a category that had more than 2,000 entries at launch, including Atlassian, Google, Microsoft, Notion and Salesforce. This path is distinct from two others: applying to list a Claude-powered agent or product for sale, and joining the Claude Partner Network as a consulting or systems integration firm.